**Q: Our client guards against sending `initialize` twice because the second one errors with `Already initialized`. Is that still how the Claude Agent SDK behaves?**

No. Version 0.3.161 of the Claude Agent SDK for TypeScript made the `initialize` control request idempotent, which means that repeating it gives the same result. A second `initialize` returns the same success payload as the first instead of an `Already initialized` error.

The same release added an optional `pending_permission_requests` field to `ControlResponse`, mirroring the field on `ControlErrorResponse`. Because the field is optional, a client should handle responses that omit it. The `Already initialized` error applies to versions before 0.3.161.